**I assumed a Claude Managed Agents agent could always read my messages while a tool call was running. Mine doesn't seem to. Did I miss a switch?**

Probably `async_tools`. It is an optional session creation field, and leaving it out means async tools are off. With it enabled, the agent keeps working and reads messages while its tool calls run. In TypeScript:

```ts
const session = await client.beta.sessions.create({
  agent: agent.id,
  environment_id: environmentId,
  async_tools: { type: "enabled" },
});
```

Two cautions apply. The field is create-only, so the session you already have cannot be switched over; set it on a new session. Enabling it also changes how your client answers calls, so read up on async tool behavior and review that part of your client code before turning it on.